Porting a Python agent definition for Claude Managed Agents (beta) to another SDK requires respelling several fields. Go developers write `Tools`, `Name`, `DefaultConfig.PermissionPolicy`, `MCPServerName` and `MCPServers`. C# shares the first three spellings but uses `McpServerName` and `McpServers`. Java and PHP use `defaultConfig.permissionPolicy`, `mcpServerName` and `mcpServers`. Taking the Go list in order, the Python equivalents are `tools`, `name`, `default_config.permission_policy`, `mcp_server_name` and `mcp_servers`.